Brewery staff ask a Claude-based assistant about tank cleaning, and one custom tool takes a while before answering with `tool_reference` blocks. The developer's first reply to the call combined those blocks with `status: "running"`, the marker that async tools use for unfinished work. The Messages API rejected it with the 400 error ``a `tool_result` that holds a `tool_reference` block``.

Because the blocks are in the call's first result, the fix is to let the tool finish and then send one final result in place of the running one. That result must contain the `tool_reference` blocks and nothing else.

The developer's next instinct was to add a sentence such as "Found two matches" beside the blocks. That trades one failure for another: text, an image, or a document next to `tool_reference` blocks returns the 400 error `cannot be mixed with other content`.